On Activity Feed events, `transparency_log_leaf_index` reports the zero-based position of an Access Transparency event in the organization's transparency log (beta, Anthropic's Compliance API). The position is known because of the order of operations: when an event becomes eligible for the feed, Anthropic appends it to the log as a leaf, meaning a log entry, and serves it on the feed afterward. The field is only a pointer. Verify the event's inclusion in the log before treating it as committed.